Step 4 of `/revise-claude-md`, a command in Anthropic's claude-md-management plugin, defines how Claude presents each proposed CLAUDE.md addition. A heading names the target file, a bold **Why:** line gives a one-line reason, and a `diff` code block shows the brief added line prefixed with `+`.

````
### Update: ./CLAUDE.md

**Why:** [one-line reason]

```diff
+ [the addition - keep it brief]
```
````